To preview a new skills dashboard, a developer at a telecom operator asked for ten course records, looped over the result, and watched the terminal keep scrolling far past ten.

Nothing is broken. She was listing Claude Academy enrollments (members' records in Anthropic's Claude courses) through the Admin API with the Python SDK. Iterating over the result of `list(...)` fetches further pages automatically, so `limit` controls how many enrollments arrive per page, not how many arrive in total. To stop at ten, she ends the loop herself:

```python
import anthropic

client = anthropic.Anthropic()

enrollments = client.organization.academy.enrollments.list(
    order_by="updated_at", order="asc", limit=10
)

for count, enrollment in enumerate(enrollments, start=1):
    print(enrollment.course_id)
    if count == 10:
        break
```

For a full import, the same loop without `break` reads everything. Access requires Claude Enterprise without HIPAA readiness enabled and a key with the `read:academy` scope.